Two on-call engineers disagree about how many helpful diagnoses in a row Claude has delivered during its trial run. One remembers a half-right answer on Tuesday and thinks it broke the count.

Anthropic's On-Call Kit settles this with `eval/shadow-log.md`, an append-only log for the shadow period, when diagnoses post to a review channel while humans respond as normal. It has one row per graded diagnosis:

```
| date | incident | grade | streak | grader | one line |
```

Rule 8 of the kit's CLAUDE.md has Claude append the row, without asking, when a grading session concludes. The streak column makes the exit decision "a lookup, not an argument." A ⚠️ (Partially correct) counts as helpful, so Tuesday's answer continued the streak. A ❌ (Wrong) or 🚫 (Harmful) resets it and must carry its proposed playbook diff, or a link to it, in the row.